**What a purple indicator in the Claude Code footer means**

Purple in the Claude Code prompt footer marked a merged pull request after version 2.1.23 (January 29, 2026). Two days earlier, version 2.1.20 had begun showing whether the current branch's pull request was approved, had changes requested, was pending, or was a draft, using a colored dot and a link that could be clicked. That footer element is the PR review status indicator.